Nadia builds document pipelines for an architecture firm whose Claude API organization uses zero data retention (ZDR). Her jobs upload drawings, submit overnight bulk runs, and start long-lived agent sessions. She sees a retention choice for her Workspace in the Claude Console and assumes it governs all of that stored data.

Its scope is narrower. The Workspace data retention setting covers API requests and responses from the Workspace. It doesn't cover features that need to store data in order to work, such as the Batch API, the Files API, and Claude Managed Agents sessions. Switching her Workspace between zero data retention and "Standard data retention (30-day retention)" therefore tells her how ordinary requests and responses are handled. For the other three features, she needs to check separately which features are eligible for ZDR.